Two verified hosts are displayed to anyone linking their Orla books to Claude: where the request originated and where their browser is going to be sent. The same step lets the user decide how far Claude's view extends, by ticking the spaces that the connection is allowed to see. Both the host display and the choice of spaces belong to the consent screen of the Orla connector.